**Q: My notes say to run `/config chrome=true` to enable Claude in Chrome by default. It doesn't do that now. What changed?**

Your notes predate Claude Code 2.1.285. That release, dated September 29, 2026, changed `/config chrome=true` so that it directs you to the `/config` panel instead of enabling Claude in Chrome by default. Open the panel and work from there:

```
/config
```

The opposite command kept its effect. `/config chrome=false` still turns Claude in Chrome off when it was on:

```
/config chrome=false
```

Update your notes so that enabling points to the `/config` panel, while disabling can remain the one-line command.